At today's meeting, a Model Context Protocol (MCP) working group agreed to back a contributor's proposal. She is looking at her draft pull request, unsure whether to edit the status herself.

That edit belongs to someone else. Once a group agrees to sponsor a Specification Enhancement Proposal (SEP), MCP's design document for a feature or process, the pull request is marked ready for review. The `Sponsor` header names the person who acts on the sponsoring group's behalf, in a form like this:

```
Name (@handle), on behalf of the Transports Working Group
```

The person named there sets the `Status` header to `draft`. From that point, review takes place in the pull request's comments, so the contributor should follow and answer feedback there.